Two tools, `CreateDocument` and `EditDocument`, appear together under the Tools heading of one plugin listing in the Claude marketplace on claude.com. Both belong to Send, the plugin whose role is to turn HTML made in Claude into a link that can be shared with others.